**Where the API key goes when registering an end customer**

An Anthropic API key can travel as a bearer token, written in curl as `-H "Authorization: Bearer $ANTHROPIC_API_KEY"`. Add `anthropic-version: 2026-10-21` and `Content-Type: application/json`, send no beta header at all, and the header set matches Anthropic's sample for registering an end customer at `https://api.anthropic.com/v1/user_profiles`. That Claude API operation is Create User Profile. Leaving out the user-profiles beta header is also the condition under which the returned profile includes the `programs` object.